**When would anyone actually need the `--beta` flag in `ant`?**

Only to override the header that `ant` would otherwise send. The Claude API's beta resources use an `anthropic-beta` request header, and the Anthropic CLI supplies the correct one for every command under its `beta:` prefix, which covers agents, sessions, environments, deployments, vaults and memory stores. This command is complete as written:

```sh
ant beta:sessions:events list --session-id session_01...
```

Pass `--beta <header>` when you deliberately want a different value, and otherwise leave it out. To see the request that went out, add `--debug`, which prints HTTP requests and responses to stderr. Check that output before sharing it, because bodies and many headers print in full.